**Q: I was browsing the Anthropic Terraform provider and saw both `anthropic_workspace` and `anthropic_beta_workspace`. Is the beta one some separate kind of sandbox workspace?**

No, it isn't a different kind of object. The `anthropic_beta_workspace` data source represents a workspace together with the arguments that are still in beta, and that workspace is the same one that `anthropic_workspace` manages. The word "beta" in the name describes the extra arguments the type exposes. The provider, installed from `source = "anthropics/anthropic"`, is itself in public beta, so breaking changes may require updates to your configuration as development continues. A minimal lookup passes the ID of the workspace you want to read:

```hcl
data "anthropic_beta_workspace" "example" {
  workspace_id = var.workspace_id
}
```